The production-cutover standard for a cost-optimized Claude API configuration is a published bar of around fifty eval cases, with at least five trials per configuration. It applies to the final decision to switch production traffic. Individual levers, meaning single changes made to reduce spend, can be judged on a smaller project eval, provided that trials are repeated until the result clears the noise. At no stage does a swing of one case justify keeping a lever or reverting it.